**`message_stop` and the message thread helper**

`message_stop` is the point in a stream at which the SDK message thread helper records the response. For that reason, read a streamed turn all the way through. The helper belongs to message threads, a Claude API beta (`message-threads-2026-08-12`) that stores a conversation server-side between turns. Code that stops reading early must end the stream so that the next turn can use the thread:

- Python: leave the `with` block.
- TypeScript: leave the loop or call `abort()`.
- Go: call `Close`.
- Java, Ruby and PHP: call `close()`.
- C#: dispose of the enumerator, which leaving `await foreach` does.